`sq.pl.spatial_scatter`, squidpy's spatial plotting function, draws one DestVI proportion map per panel in the spatial transcriptomics reference of the scvi-tools skill (Bio-Research plugin, anthropics/knowledge-work-plugins). DestVI estimates cell type proportions per spot, stored in `prop_` columns of `adata_spatial.obs`. A matplotlib 2 by 2 grid with `figsize=(12, 12)` supplies the axes, and each call passes `ax`, a title and `show=False`.

```python
import matplotlib.pyplot as plt

cell_types = ['T_cell', 'Tumor', 'Fibroblast', 'Macrophage']
fig, axes = plt.subplots(2, 2, figsize=(12, 12))

for ax, ct in zip(axes.flat, cell_types):
    sq.pl.spatial_scatter(
        adata_spatial,
        color=f'prop_{ct}',
        ax=ax,
        title=ct,
        show=False
    )

plt.tight_layout()
```